A researcher who likes working in Claude Code is now scripting an agent in Python to reorganize her lab's analysis repository. She started typing out a list of tool names from memory, hoping to match what Claude Code offers, and worries that she missed some.

The Python Agent SDK has a type for this: `ToolsPreset`, a preset tools configuration for using Claude Code's default tool set. It is a `TypedDict`, so at runtime it is a plain dict, and each of its two keys has a single allowed value. `type` is `"preset"` and `preset` is `"claude_code"`:

```python
claude_code_tools = {"type": "preset", "preset": "claude_code"}
```

That value refers to the default set as a whole, so she does not have to name the tools one by one.